**Q: Claude has dictation and voice mode. Which one do I use?**

Start from where you are. If you already know what you want to say or do, use dictation, which turns your speech into text in the message box and gets you a written reply. If you're trying to figure something out or want to practice, open voice mode, where you and Claude talk back and forth aloud.

Still unsure? Decide by the output you want back. Text you can read and reuse points to dictation, while a conversation points to voice mode. Speaking a request you've already settled on is a dictation job, and talking through a decision you keep circling is a voice mode job.